**I'm new to customer-managed encryption keys (CMEK) in Claude. What states can my key be in, and how does it move between them?**

A CMEK key has four states:

- **Not attached:** the starting point.
- **In use:** Claude reads and writes your data.
- **Unavailable:** requests fail.
- **Deleted:** Anthropic can't recover your data.

Attaching the key moves it from not attached to in use, and that step is one-way. Disabling the key or removing Anthropic's access moves it from in use to unavailable within 1 hour. Re-enabling the key or restoring access returns it to in use. Deleting the key, whether it is in use or unavailable at the time, moves it to deleted.